**Q: Our provisioning pipeline reruns often. What happens if it attaches a Claude Tag Bundle to a place that already has it?**

You get back the attachment that's already there. A Bundle is a named set of access for Claude, and each attachment to a Slack channel or workspace is a Bundle target with a `btgt_` ID. Repeating the attach for the same Bundle in the same place returns that existing target. In Python, running this twice yields the same target:

```python
client = anthropic.Anthropic()

target = client.beta.organization.claude_tag.bundles.targets.create(
    "capp_011CZkZjLP1cWxj5EtMmdgbq",
    target={
        "type": "slack_channel",
        "slack_channel_id": "slch_011CZkZmRt4vNq8sHbYw2KdX",
    },
)
```

The Claude Tag API is in beta and serves Claude Enterprise organizations only.